A data analyst at a trading desk knows his written instructions sometimes contain small errors. He wonders whether an AI model would notice one or simply carry it through the whole job.

One customer account in Anthropic's November 12, 2026 article speaks to this. Frank Corrao leads central equity quant research engineering at the investment firm Walleye Capital. He said that at higher effort settings, where the model thinks longer, Claude Opus 5.5 "detected that the minute indexing in our own instructions was off by one and corrected for it, noting that this would cost it points with the grader." Corrao continued: "It was right, and no model we've tested had caught and acted on that before."

The observation is Corrao's, drawn from his firm's testing, and it concerns higher effort settings specifically.